**Q: Someone on my team hit their spending cap and asked for more. How do I approve that from the terminal with the Claude API?**

Send a POST to the Approve Spend Limit Increase Request endpoint with the pending request's ID in the path and the new limit in the body:

```bash
curl https://api.anthropic.com/v1/organizations/spend_limit_increase_requests/$SPEND_LIMIT_INCREASE_REQUEST_ID/approve \
    -H 'Content-Type: application/json' \
    -H 'anthropic-version: 2026-10-21' \
    -H "Authorization: Bearer $ANTHROPIC_API_KEY" \
    -d '{"amount": "50000", "period": "monthly"}'
```

The call writes a per-user spend limit at `amount` for the requester and moves the request to `approved`. The amount is in minor units, so `"50000"` is $500.00 in USD. If you omit `period`, it defaults to the period the member was blocked on. Anthropic emails the requester unless you set `suppress_notification`.